**Questions and answers: dividing work among agents in the cwc-workshops materials**

*Which of Anthropic's Code with Claude workshops build research teams?*
Two in the GitHub repository anthropics/cwc-workshops do, both on Claude Managed Agents. *Deal Desk* lives in `production-ready-agent/` and covers M&A research. *The Research Desk* lives in `research-desk/` and covers SEC filings.

*How does Deal Desk split its work?*
A coordinator hands tasks to four research sub-agents that run in parallel. It also draws prior-deal lessons from a memory store and connects to Linear through MCP (Model Context Protocol). The result is a graded investment thesis.

*How does The Research Desk differ?*
Its lead agent starts as a bare agent that the participant wires up. A versioned update promotes that same agent into a head of research, which dispatches one analyst session per ticker. The dispatch goes through a custom tool, and the participant's own server fulfils it.

*What does the user see in each?*
Deal Desk has a chat-first UI that streams every event and every gated tool call. The Research Desk runs behind a self-hosted Next.js console.

*What else is part of The Research Desk?*
It includes sub-agent specialists, an edgartools Skill, scorecards graded by outcome, a shared memory store and a deployment that produces a weekly memo.

*Is there a workshop for breaking up an existing large agent?*
Yes. *Compose Multi-Agent Systems with Skills and MCP*, in `agent-decomposition/`, takes an inventory agent whose prompt runs to 400 lines and decomposes it into skills, code execution and callable_agents on Claude Managed Agents. Each step is checked with evals.